### The `managedSettings` key in helper output

`managedSettings` is the key under which a Claude Code `policyHelper`, the executable that computes managed settings at startup, must place its settings in the JSON it prints to stdout:

```json
{
  "managedSettings": {
    "permissions": { "deny": ["Read(//etc/secrets/**)"] }
  }
}
```

A bare settings object without that key still parses, with `managedSettings` undefined, so nothing is applied and Claude Code reports no error. When a helper exits `0` with an envelope that omits `managedSettings`, it contributes no managed settings and the other managed sources apply as usual.